**Tracking down edits that invalidate preserved thinking blocks with Claude Code**

A Claude API integration can lose reasoning when it alters prior turns, changes its system prompt or modifies its tool list in ways that invalidate preserved thinking blocks. Claude Code has a workflow that locates those edits and quantifies the reasoning lost to each. Fixes come singly, with a fresh measurement following every change. To start it, use Claude Code v2.1.282 or newer and type `/claude-api preserved-thinking-migration`, a workflow of the bundled `/claude-api` skill.